**Groups and group spend limits in Claude Enterprise**

Groups and group spend limits are features for Claude organizations on the Enterprise plan. They are administered in two different places, each with its own permission. Organization settings > Groups is where groups are managed, and it is open to Owners, Primary Owners, and custom roles whose Identity & Access permission is set to "Can manage." Organization settings > Usage is where group spend limits are managed, and it is open to Owners, Primary Owners, and custom roles whose Billing permission is set to "Can manage."